# AI Fluency for Scientists (beta): course profile

AI Fluency for Scientists is a Claude Academy course, currently in beta. It is a structured program that teaches scientists how to approach their work in an AI-fluent way. The course has 40 lessons, takes about 3 hours in total, and does not award a completion badge.

Its audience is working scientists in the life sciences, whether their work is at the bench, computational or clinical. No experience with AI is needed to start. A single lesson takes 2 to 7 minutes, and most lessons are hands-on exercises carried out in Claude.

The material is arranged in six sections, each with a stated result:

1. **Lay the groundwork** ends with an understanding of different approaches to collaborating with AI and rules for what to share.
2. **Give AI the context and goals it needs** ends with an AI that knows the learner's research, methods and goals, plus five experiments to try with it.
3. **Build good habits for working with AI** ends with seven habits that improve results from any AI tool while the thinking and decisions stay with the scientist.
4. **Learn to work agentically** ends with a tested skill (written instructions that Claude opens when a job matches them) and an agent that reports on the field every week.
5. **Find the edge of Claude's evolving capabilities** ends with a first-hand sense of how far AI can go today and a more ambitious version of one of the learner's ideas.
6. **Set benchmarks for the progress that matters to you** ends with a personal benchmark for judging new models.